The longest-serving developer at a small payroll vendor retypes the same build commands and house rules every time she opens a session with her coding agent. Most of that knowledge exists only in her head and an old wiki. Anthropic's AI-native SDLC playbook answers this with `CLAUDE.md`, a file that gives Claude the context a new joiner would need: conventions, commands, architecture, and the mistakes the team sees most often.

The agent reads the file at the start of every session. The whole team maintains it and iterates on it whenever a mistake is made. Setup has no prerequisites and needs only a repo, Claude Code installed, and one engineer who knows the codebase well. She begins by running `/init` in the repo, which generates a starting `CLAUDE.md`, and cuts it down to what a newcomer needs on day one.